Before naming her endpoints after an unannounced bicycle model, a developer at a bike manufacturer asks what her deployment reports to Anthropic just by coming online.

With a Claude Enterprise MCP tunnel, the tunnel client in her network opens an outbound connection, and a proxy forwards requests along named routes to MCP servers. When the tunnel client connects, it sends Anthropic:

- The tunnel ID
- The names given to routes, such as `docs`
- The versions of the tunnel client and the proxy
- The version of the chart, if the deployment uses Helm

The chart version applies only to Helm deployments. Route names are on the list, so whatever she calls a route is sent to Anthropic at connection time. A plain label like `docs` keeps the bicycle's name out of that data.